**Q: A counterparty has refused consent on a deal we closed. Will the corporate-legal integration-management skill tell me whether we have an indemnification claim or a breach of the purchase agreement?**

It will flag the refusal but will not answer that question. The integration-management skill in Anthropic's corporate-legal plugin states that it does not advise on indemnification claims or purchase agreement breach. When a consent is refused or a deadline is missed, it flags the situation, and the legal analysis of consequences is the attorney's call. The skill's sample flag for a refused consent says the purchase agreement obligation may be unmet and suggests considering outside counsel review of an indemnification claim.